**Fallback state in client-side fallback**

Fallback state is what client-side fallback on Claude Platform relies on to keep a conversation in one place after a refusal. Client-side fallback is one of the ways to get an answer from another Claude model when the requested model declines. Once that other model has responded, the fallback state keeps the conversation's later turns on it. The server-side form of fallback does the equivalent job with sticky routing.